The Usage, Cost, and Rate Limits tabs appeared in Anthropic's Developer Console on June 27, 2024. Usage and Cost showed Claude API usage and billing, broken down by dollar amount, token count, and API keys. Rate Limits had a different job, which was to show the developer's current API rate limits.